The two registers of the claude-for-manufacturing intake form, `missing_register` and `ambiguous_register`, hold two different problems found while reading an RFQ (request for quote). The missing register is for a field that was never stated, which calls for a question to the customer. The ambiguous register is for a field stated contradictorily in two places, which calls for a decision. The contract keeps the registers separate because merging them loses that distinction.